**`claude plugin validate` and TypeScript hooks modules**

`claude plugin validate` is the Claude Code command that checks a plugin. In version 2.1.323 (November 12, 2026) it gained type checking of a plugin's hooks module written in TypeScript. Each finding from the type check is reported as a warning. Adding the `--strict` flag makes validation fail on such a finding.

```
claude plugin validate --strict
```